The portfolio-rebalance-review skill in Anthropic's Claude for Financial Advisors plugin has a rule for draft plans that sell from a concentrated position with a large embedded gain. Beside that row, Claude notes that the sale realizes the gain and forfeits any step-up in basis at death, for the advisor to weigh against the client's circumstances. Claude is told never to estimate the client's holding horizon or health, and never to let either one decide whether a row is drafted.